The Zoom portal is where cloud recordings made with the Zoom Video SDK for Web become available, according to the recording guide in the partner-built Zoom plugin (anthropics/knowledge-work-plugins repository). The guide ties their arrival to the close of the session: after the session ends, the recordings appear in the Zoom account.